**Q: The URL has the skill ID before the version, so I wrote `client.skills.versions.retrieve(skill_id, version)` in the Anthropic Python SDK. Why is that wrong?**

The argument order doesn't follow the URL. The signature is `retrieve(version, *, skill_id)`: the version comes first, and the `*` makes `skill_id` a required keyword-only argument that you must pass by name. The `delete` method has the same shape.

```python
v = client.skills.versions.retrieve(version, skill_id=skill_id)
gone = client.skills.versions.delete(version, skill_id=skill_id)
```

`retrieve` sends GET to `/v1/skills/{skill_id}/versions/{version}` and returns a `SkillVersion`. `delete` sends DELETE to that same path and returns a `DeletedSkillVersion`. By contrast, `client.skills.versions.create` and `client.skills.versions.list` do take `skill_id` as their first argument.